Signing in to a website in Claude Desktop's built-in browser can require a one-time code sent by email. From 2026-12-29 (v20.10192.0), third-party (3P) deployments could let Claude look up such a code in connected apps and offer it, with the user approving every one. The trade-off was that each code remained in the chat and its logs. The setting for this was `builtinBrowserSignInCodesEnabled`, which had to be `true`; it started off and was absent from the Enterprise Admin Console.